**Could someone show a complete hello-world for Claude in Rust? I learn best from a whole program.**

Here is the basic pattern for the Anthropic SDK for Rust (public beta, `anthropic` crate 0.1.0 and later). It is an async `main` under `#[tokio::main]` that returns `anthropic::Result<()>`:

```rust
use anthropic::{
    Client,
    types::messages::{MessageCreateParams, MessageParam, Model},
};

#[tokio::main]
async fn main() -> anthropic::Result<()> {
    let client = Client::from_env()?; // reads ANTHROPIC_API_KEY

    let params = MessageCreateParams::new(
        Model::ClaudeOpus5_6,
        [MessageParam::user("Hello, Claude")],
        1024,
    );
    let message = client.messages().create(params).await?;
    println!("{}", message.text());
    Ok(())
}
```

The program creates a client from the `ANTHROPIC_API_KEY` environment variable, builds a request with one user message, awaits the Claude API's reply and prints its text. It needs Rust 1.94.1 or later, a C compiler for the default TLS library, and tokio for the default HTTP client.